A new hire on a furniture-assembly guide generator is told to learn the Console by clicking around, on the assumption that any toggle can be flipped back. On the app's **Permissions** tab he finds `org:billing_attribution`.

That entry is an exception to the assumption. The product uses Linked billing, the beta Claude Platform feature that lets manufacturers pay for Claude usage through their own organizations, and `org:billing_attribution` is a deprecated scope that the tab may still list. Once removed, it can't be restored.

The scope that lets an app bill its customers is `billing:attribution`. An app gets it when **Bill and link to organizations** is selected at creation, and a correct setup displays it turned on under **Billing** on the **Permissions** tab. He should confirm that one and treat removal of the old scope as a permanent decision.